**Q: My tool produces an image plus a short caption. Can a tool result in MCP sampling carry both, or just a string?**

It can carry both. In the Model Context Protocol (MCP) 2026-07-28 schema, `ToolResultContent` is the block that returns a tool's result to the assistant, and its required `content` field is an array of `ContentBlock`, typed `ContentBlock[]`, rather than a bare string. It holds the unstructured result of the tool use and can include text, images, audio, resource links and embedded resources, so an image and a text caption fit as two entries. The format is the same as `CallToolResult.content`. One caveat: `ToolResultContent` is deprecated as of protocol version 2026-07-28 (SEP-2577) and remains in the specification for at least twelve months.